**A hook that calls out to a URL is not classed as `remote`**

Posting to a URL sends data away from the place where a member's session runs, which may be the member's own computer. A plugin hook that does this still does not make the version `remote`, a value reserved for MCP servers, CLIs and things that count as one. In the Claude Enterprise Plugins API, a non-`remote` version that declares any hook, or settings applied to the member's app, has its `reach` field set to `privileged`.